**Q: Our pipeline already hands `TRACEPARENT` to the Anthropic CLI so traces continue. Is there an equivalent for OpenTelemetry baggage?**

There is: the `BAGGAGE` environment variable. Anthropic CLI (`ant`) 2.9.0, released on 2026-11-10, began reading OpenTelemetry baggage from it. API requests send the value of `BAGGAGE` in the `baggage` header, the same way they continue the trace in `TRACEPARENT`.

The condition is that tracing must be on. Under the OpenTelemetry support added in 1.41.0 (2026-10-14), spans were exported when `OTEL_EXPORTER_OTLP_ENDPOINT` or `OTEL_EXPORTER_OTLP_TRACES_ENDPOINT` was set, and tracing was off otherwise. Set one of those variables along with `BAGGAGE`.